A newly promoted support manager at a logistics firm is preparing a one-page handout for agents who pass difficult tickets to other teams. He wants a short list of habits that covers the whole handoff, from the first message to the last note.

The customer-escalation skill in Anthropic's customer-support plugin (repository anthropics/knowledge-work-plugins) ends with seven escalation best practices that fit this purpose:

1. Always quantify impact.
2. Include reproduction steps for bugs.
3. Be clear about what you need.
4. Set and communicate a deadline.
5. Maintain ownership of the customer relationship, even after the technical issue is escalated.
6. Follow up proactively.
7. Document everything.

Several carry a stated reason. Vague escalations get deprioritized, reproduction steps are the #1 thing engineering needs, urgency without a deadline is ambiguous, and the escalation trail is valuable for pattern detection and process improvement.